Graduates who grew up working with AI can show a company uses of technology that it had not thought possible, and that prospect is what DoorDash finds exciting about new-grad talent. For those finishing college, the encouragement was brief: "stay curious, play around with the tools." It came from DoorDash's CTO and co-founder Andy Fang, in an Office Hours conversation with Anthropic's Boris Cherny.